**No cache hits after moving instructions into `messages`**

A developer may move late instructions out of the top-level `system` field to protect the cache on the Claude API and still see nothing cached. The first thing to check is whether the request has `cache_control` at all. Prompt caching must be enabled explicitly, through top-level automatic caching or a breakpoint on a content block. Mid-conversation system messages, the `role: "system"` entries placed inside `messages`, keep an existing cached prefix intact, but they never write a cache entry just by being present.